A backend developer at a museum generates audio-tour scripts with the Anthropic Python SDK on legacy Claude Haiku 4.5. Long scripts get cut off at 4096 tokens, and he has been rerunning the whole request in the hope of a shorter draft.

Prefill continuation, shown in a Claude Cookbook notebook from May 8, 2024, keeps the text he already has. The second request resends the original prompt unchanged and appends the truncated output as the final assistant message:

```python
import anthropic

client = anthropic.Anthropic()
MODEL_NAME = "claude-haiku-4-5"
prompt = "Write a tour script for all five galleries."

message = client.messages.create(
    model=MODEL_NAME,
    max_tokens=4096,
    messages=[{"role": "user", "content": prompt}],
)

message2 = client.messages.create(
    model=MODEL_NAME,
    max_tokens=4096,
    messages=[
        {"role": "user", "content": prompt},
        {"role": "assistant", "content": message.content[0].text},
    ],
)
print(message2.content[0].text)
```

This pattern works only with `claude-haiku-4-5`. Current models, including Claude Haiku 5.5, return a 400 for the second request because it ends with an assistant message.